**Q: Quickest way to see which Salesforce API versions my org has, and to confirm my token works?**

Those are two separate calls in the Salesforce REST API reference that ships with the salesforce plugin in Anthropic's claude-tag-plugins repository.

```
GET /services/data/
GET /services/data/vXX.0/
```

The first path has no version segment, and it lists every API version that the org supports. The second includes a version in place of `vXX.0` (the reference uses `v66.0`) and lists the resources available for that version. The reference recommends this second call as a good authentication sanity check, so send it with your `Authorization: Bearer ${SALESFORCE_ACCESS_TOKEN}` header when you want to test the token.